**A folder that was supposed to be off limits for writing**

To protect hand-written documentation, an open-source maintainer named Chidi added the deny rule `Write(docs/**)` to Claude Code's settings and assumed that the folder was covered.

That rule is never consulted. Claude Code checks file permissions against `Edit` and `Read` rules only, so a `Write`, `NotebookEdit`, `MultiEdit` or `Glob` rule with a path plays no part in the check. Since v2.1.210, Claude Code warns that such a rule "is not matched by file permission checks" when it finds one in a settings file, in managed settings, or in a `--allowedTools`, `--disallowedTools` or `--settings` value. A `Glob` rule in `--allowedTools` is accepted without warning.

Claude Code keeps the rule and changes nothing else, so the repair is up to Chidi. He writes this instead, because `Edit` rules cover all file-editing tools:

```text
Edit(docs/**)
```